An MCP client keeps the same bearer token when a server sends the user to a browser URL to supply sensitive information or grant third-party authorization. The client has one job in that exchange, which is to give the user context about the URL that the server wants opened. This division of work belongs to URL mode elicitation, the out-of-band mode from Model Context Protocol proposal SEP-1036, created on 2025-07-22. The proposal is a Final historical record that leaves out any later protocol changes.